`managed-agents-2026-04-01` is the standard beta header for Claude Managed Agents, and it covers the advisor entry, the `multiagent` roster item that names a more capable model for the agent to consult mid-turn. Besides the header, Python users need a recent enough SDK: the typed roster shape requires `anthropic>=0.121.0`. A setup that meets both conditions:

```python
# pip install -U "anthropic>=0.121.0"
import anthropic

BETAS = ["managed-agents-2026-04-01"]
client = anthropic.Anthropic()
```

The `BETAS` list is then passed as `betas=BETAS` on calls such as `client.beta.agents.create`.